A chart that belongs to an eval prompt's input should be visible before the conversation starts. The hillclimb report (claude-api skill, state schema v2) handles this by drawing a row's input artifacts above the first user turn in the transcript view.

```json
{
  "id": "chart-03",
  "prompt": "Describe the trend in this chart.",
  "attachments": [{ "kind": "image", "ref": "inputs/chart.png" }],
  "results": { "baseline": [] }
}
```

That placement applies to the entries of the optional `attachments` array, of type `Attachment[]`, on an `Example`.